A mobile team's Claude agent adds new strings to locale files and opens pull requests. The eval reads the agent's conversation log and passes any run that describes sensible steps. Twice, a passing run left the app unable to build.

For an agent that writes code, edits files or calls APIs with side effects, the primary grader is a programmatic check of the end state, meaning what the agent left behind. Each case runs in a throwaway checkout, container or workspace. Code then confirms that:

- hidden tests pass;
- the diff applies cleanly and touches only the intended files;
- the linter and type checker are clean;
- the expected file, row or API side effect exists;
- nothing off-limits was touched;
- the step count stayed within budget.

For this team, that means checking that each new key exists in every locale file and that only those files changed.